Each night, a library catalog service tags thousands of books through Claude's Message Batches API, in a workspace protected by the organization's own encryption key. Worried about short outages of the key service, the developer starts writing a loop that resubmits affected items.

For this failure, the loop is unnecessary while the batch is still running. With a customer-managed encryption key (CMEK), stored in your key management service (KMS), requests can fail when Anthropic can't reach the key, as in a KMS outage. The Message Batches API retries those requests for you until the key is available or the batch expires. Retrying stops at expiry, so the developer should plan for an outage that outlasts the batch.

Direct Messages API calls work differently: they return a 503 error with the code `cmek_key_unreachable`, and the caller can retry them.